# Design note: safeguards in Claude for PowerPoint on an Enterprise plan

Claude for PowerPoint has two safeguards that act at different points. One is set by the organization and decides which files Claude works with. The other falls to the user and decides whether a risky action goes ahead.

**Organization level: sensitivity label blocking.** Enterprise plans let an organization block Microsoft Purview sensitivity labels in Claude. Once blocking is on, three rules hold:

| Situation | Result |
|---|---|
| The presentation has a blocked label | Claude does not work with it |
| An attached file has a blocked label | Claude does not upload it |
| Claude cannot read the presentation's label | Claude does not work with it |

The last row shows that an unreadable label leads to refusal: Claude does not proceed with a presentation whose label it is unable to read.

**User level: confirmation of risky operations.** Prompt injections are hidden instructions in a file that try to trick Claude into unintended actions. Vendor files, data imports, downloaded templates, and collaborative documents can all carry them. In testing, scenarios were found where the add-in, if allowed to act without verification, could be manipulated into extracting sensitive information, modifying critical data, or performing destructive actions. Claude therefore asks the user to confirm a risky operation before it runs. Users should read these confirmations carefully, particularly when working with files from external sources.

**How the two relate.** Label blocking acts on a file's sensitivity label, while confirmations act on an operation Claude has proposed. An organization with blocking turned on still needs its users to review confirmations.